`RetryableException` and repeated `$next` calls give Anthropic PHP SDK middleware, the code that runs around each HTTP request, two ways to cause a retry. Throwing `Anthropic\Core\Exceptions\RetryableException` leaves the work to the SDK, which retries the attempt and throws that exception unchanged once no retries remain. Calling `$next` several times sends the follow-up requests from the middleware itself. In this example, `shouldTryAgain()` is your own function.

```php
$middleware = function (RequestInterface $request, \Closure $next): ResponseInterface {
    $response = $next($request);
    if (shouldTryAgain($response)) {
        $response = $next($request);
    }
    return $response;
};
```